**How do I run one turn of the Ruby tool runner, add a message, then let it finish?**

The tool runner, the beta helper in Anthropic's Ruby SDK that executes Claude's tool calls in a loop, offers `next_message` for single steps. When it returns, that turn's assistant message and tool result already sit in `runner.params[:messages]`. Next, `feed_messages` injects a follow-up; pass messages as separate arguments (a splat), because it doesn't take an array. `params.update` alters request settings in place, and `run_until_finished` completes the loop. `GetWeather` below stands for your own tool class.

```ruby
runner = client.beta.messages.tool_runner(
  model: Anthropic::Model::CLAUDE_OPUS_5_6,
  max_tokens: 1024,
  max_iterations: 10,
  tools: [GetWeather.new],
  messages: [{role: "user", content: "What's the weather in San Francisco?"}]
)

message = runner.next_message
runner.feed_messages({role: "user", content: "Also check Boston."})
runner.params.update(max_tokens: 2048)
runner.run_until_finished
```